**Debugging a bad recommendation: if I open the advisor thread's own events in Claude Managed Agents, can I see how it reasoned?**

No. The advisor's thinking is never surfaced in Managed Agents (beta), including when you list the events of the `anthropic.advisor` thread that the platform creates for a consultation. What you do find there is the advice itself, as an `agent.thread_message_sent` event. That's the same advice the primary thread gets as `agent.thread_message_received`; the sent event appears only in the advisor thread's own events and not on the session's event stream.

Listing the thread doesn't get around redaction either. An advisor model with redacted results, such as `claude-opus-5-6`, shows `[{"type": "redacted"}]` on every client surface, while Claude Opus 4.8 returns readable text. Amazon Bedrock doesn't support advisor models.